**Printing a timeline of an agent's edits**

A teammate asks how many times an agent's configuration has been revised and when. The Claude Managed Agents beta creates a version for each update that changes the configuration, so the version history holds the answer. It arrives in pages, all of which the SDK can retrieve. A Python loop prints the number and time of each entry:

```python
for version in client.beta.agents.versions.list(agent.id):
    print(version.version, version.updated_at.isoformat())
```

The operation behind `client.beta.agents.versions.list` is named List versions.